SDK Maintainers are one of the related groups named in the charter of the Model Context Protocol (MCP) Authorization Interest Group. The connection is that MCP SDKs ship the auth client implementations. The Interest Group's findings should therefore inform cross-SDK auth ergonomics and defaults, meaning how authorization is used and how it is set by default across the SDKs.